A developer at a language-learning company wrote a halt script for a lesson-generating agent back when the server was freshly installed. Since then the company has turned on single sign-on, and she wonders which header the script should send now.

A self-hosted Claude Managed Agents server starts without single sign-on, which is why a default pause request authenticates with the server API key in an `x-api-key` header. With a single sign-on token, an `Authorization` header replaces that one, on the pause request and on later requests:

```bash
curl "$ANTHROPIC_BASE_URL/v1/agents/agent_local_011CYm1BLqPXpQRk5khsSXrs/pause" \
  -sS \
  --fail-with-body \
  -X POST \
  -H "Authorization: Bearer $ANTHROPIC_AUTH_TOKEN" \
  -H "anthropic-version: 2026-10-21" \
  -H "anthropic-beta: managed-agents-2026-04-01"
```

She drops `x-api-key` entirely. The token must belong to an administrator or the agent's creator, and the single sign-on settings may now refuse the old key.